**Do I have to start a new session to change approvals?**

*One session is halfway through a long job and keeps stopping for approval. I loosened the agent's permissions and nothing changed. Is restarting my only option?*

No restart is needed, but you updated the wrong object for this goal. In Claude Managed Agents (beta), a running session keeps the toolset configuration it was created with, and permission policies are part of that configuration. Updating the agent affects only sessions created afterward.

To change the policies of the session in progress, update that session's tools. Your earlier edit to the agent remains in effect, so any session you create from now on will use the looser permissions. The rule holds in the other direction too: tightening the agent leaves existing sessions unchanged.